**Q: My impression is that AgentPhone pitches a phone number as part of an agent's identity, not just a way to send texts. Is that a fair reading?**

Yes, that matches what AgentPhone says about itself. AgentPhone is a connector in the Claude marketplace that gives AI agents their own phone line. According to its listing, the product is built for two-way conversation, and that design makes voice and messaging "a first-class communication and identity channel for agents." The listing names three things this lets agents do: reach customers, coordinate with people and run calls end to end. The two-way design behind the claim is that an agent can read an incoming text thread or handle a live call and respond in context.